**Q: I saw something called AWS Core while browsing plugins for Claude. What is it for?**

AWS Core is a plugin listed in the Claude plugin marketplace at claude.com/marketplace/plugins/aws-core. Its stated purpose is to "Build, deploy, and operate applications on AWS." According to its listing, the plugin does this by supplying skills in three broad areas: authoring infrastructure-as-code, using core AWS services, and completing common tasks. That scope covers the life of an application on AWS from the first resource definitions through deployment and day-to-day operation. The longer description on the listing names the tools involved, such as CDK and CloudFormation for infrastructure, Lambda and ECS/Fargate among the services, and a set of database engines that includes DynamoDB and Aurora DSQL.